With a board meeting an hour away, Ingrid, a finance director, asks Claude to tidy a budget memo in Google Docs. She sits on her hands while it works, afraid that typing will cause a clash. She doesn't have to wait.

Claude's live editing for Google Docs, Sheets, and Slides lets a person and Claude work in the same file at the same time. The file opens in a pane beside the chat on Claude on the web in Chrome, or on Claude Desktop with the built-in browser turned on. Claude re-reads the current content before each change it makes. In a busy file, with edits arriving quickly, Ingrid should still check the result before sending the memo out.